When deciding which AI agent projects come first, organizations are advised to favor two kinds of use case over merely digitizing the manual processes they already have. One kind amplifies expert judgment, with data analysis as the example. The other eliminates low-value work, with process automation as the example. That recommendation comes from the 2026 State of AI Agents Report.